**Finding a word that Claude wrote an hour ago**

Somewhere in a long Claude Code conversation, Claude named the column that broke a data analyst's query. He has been paging upward and skimming for it. In fullscreen rendering, a research preview that `/tui fullscreen` turns on, transcript mode has its own search.

He presses `Ctrl+o` to leave the normal prompt for transcript mode, then `/` to open the search bar, and types part of the column name. `Enter` accepts the search. `Esc` cancels it and puts the view back at the scroll position he had before. To step through the results he uses `n` for the next match and `N` for the previous one; these two keys work after the search bar is closed.